# Troubleshooting: Claude Tag can't list issues from our own GitLab instance

**Symptom.** An admin added the Claude Tag GitLab connector for a self-managed GitLab instance, and a request in a channel to list a project's open issues doesn't return them. With access configured correctly in a channel where GitLab applies, Claude answers that request with the issues and doesn't prompt for credentials.

**Check that the token is registered and applies here.** In **Organization settings > Claude Tag**, open the **Claude's connectors** tab and look for GitLab. On GitLab's page, the **Access from** table should list the token, and **Used at** shows where it applies. A token that isn't GitLab's first starts off everywhere until its places are picked under **Assign access**.

**Check the hostname.** A self-managed instance's hostname belongs under **Allowed websites**, found on the **Advanced** tab of the **Connect GitLab** form. An admin has to enter it there.

**Check the network.** Self-managed instances are supported only when the public internet can reach them. If the server sits on a private network and has no public address, an Anthropic-hosted environment can't connect to it.

**Check membership.** Claude acts as the GitLab account that owns the token. That account has to be a member of the project or of its group, and the role it holds determines which API calls succeed.

**Retest.** Return to the same channel and ask Claude again for the open issues in one of your projects. A list of issues with no credential prompt means the connector works.